A data engineer's helper agent needs two MCP servers. One, called `warehouse`, is already configured for the project, and he doesn't want to repeat its settings. The other isn't configured anywhere yet.

`AgentMcpServerSpec` in the TypeScript Agent SDK covers both cases. It specifies one MCP server for a subagent and takes two forms: a string naming a server configured at local, project or user scope, or a record that maps one server name to its config. The `mcpServers` field of `AgentDefinition` holds an array of these entries.

```typescript
const analyst: AgentDefinition = {
  description: "Use for questions about sales data",
  prompt: "You analyze sales data.",
  mcpServers: ["warehouse", { metrics: metricsConfig }]
};
```

His `metricsConfig` value must have the type `McpServerConfigForProcessTransport`, which is `McpStdioServerConfig | McpSSEServerConfig | McpHttpServerConfig | McpSdkServerConfig`.